**403 Forbidden on Compliance API directory endpoints**

403 Forbidden from the Claude Compliance API's directory endpoints, which list organizations, users, roles, and groups, has two known causes worth checking.

1. Wrong key type: the call was authenticated with an Admin API key (`sk-ant-admin01-...`), while only a Compliance Access Key (`sk-ant-api01-...`) is accepted.
2. Missing scope: the call went to List organization users with a key that lacks `read:compliance_user_data`. Holding `read:compliance_org_data` alone is not enough for that endpoint.